**`https://zoom.us/oauth/token` as a scope lookup**

The URL `https://zoom.us/oauth/token` appears in the Zoom plugin's OAuth scopes-architecture guide as the API to get a token's scopes, meaning the permission strings that limit what the token can access. The guide belongs to the partner-built Zoom plugin in Anthropic's knowledge-work-plugins GitHub repository. Its command passes the token in an `Authorization: Bearer` header, with `{access_token}` standing in for the real token value:

```bash
curl -H "Authorization: Bearer {access_token}" \
  https://zoom.us/oauth/token
```